**Q: I keep seeing "Read AI" in the Claude marketplace. What is it, and what does it add to Claude?**

Read AI is an AI meeting notetaker and meeting intelligence platform. In the Claude marketplace it appears under the title "Read AI – AI Meeting Notes, Transcripts & Summaries", with the short description "Meeting notes, transcripts & action items in Claude". It brings four kinds of meeting material directly into Claude: notes, transcripts, summaries and action items. Once the two are connected, you can work with what was said and decided in your meetings from inside a Claude conversation. The listing has an "Add to Claude" link for adding it.